Some bicycle repair shops using a service-ticket summarizer connected their Claude organizations without granting long-lived access, so the back end holds only a short-lived access token for them. After an admin archived the old workspace partway through a move, those tokens went dead within a few minutes. The developer fears the shops are disconnected.

They aren't. Under Linked billing, a beta Claude API feature that bills a customer's own Claude organization, archiving the app's earlier default workspace too soon stops the access token of a customer without a refresh token within a few minutes, yet that customer stays linked once a new default workspace is chosen.

Recovery for these shops is to approve again: the same approval as their first link, with their existing user profile and no unlinking. Shops that did have a refresh token differ. Stop refreshing them immediately, and have them link again after choosing the new workspace.